Anthropic has refused to attach a key to the workspace behind a comic-book translation tool. The developer has reread his key policy and his IAM role several times and found nothing wrong in either.

Two organization-level conditions sit outside both of those documents. Before a customer-managed encryption key (CMEK) is attached to a workspace on Claude Platform on AWS:

1. The Compliance API must be on.
2. Anthropic must have approved the organization for Access Transparency.

When these aren't both met, Anthropic can refuse to attach the key, and editing the AWS KMS key policy satisfies neither condition. The developer's next step is to confirm that the Compliance API is on and that the Access Transparency approval has been granted, then try attaching again. Because the approval comes from Anthropic, a team planning CMEK should have it in hand before scheduling the attach step.